A Model Context Protocol (MCP) server that keeps its state in the protocol-level session breaks when sessions are removed, and its author should first work out what kind of server it is. A gateway that routes by session ID, an HTTP server with a session-scoped state map and a server that tags logs with the session ID each migrate differently. The proposal that made this breaking change and sorted the migration paths by server category is SEP-2567 (Sessionless MCP via Explicit State Handles, created 2026-03-11, status Final).